An analyst on a utility company's digital team wants to count how often visitors begin and finish a conversation with the Zoom assistant on the billing page. She asks the front-end developer what the page can listen for.

The virtual-agent skill in the Zoom plugin, a partner-built Claude plugin for Zoom integrations, lists six events for Zoom Virtual Agent on the web:

```text
open
close
show
hide
engagement_started
engagement_ended
```

For her counts, the developer would look at `engagement_started` and `engagement_ended`. The other four share their names with control calls that the page can make. In the lifecycle the skill describes, listeners for these events are registered in step three, after waiting for `zoomCampaignSdk:ready` or `waitForReady()`, and they are removed in step six, during page teardown.